**Briefing: reporting rules in the review-reputation skill**

The review-reputation skill, part of Anthropic's Small Business plugin, gives Claude four rules about how gaps and numbers are reported to a business owner.

*A throttled connector is named.* PayPal, the skill notes, throttles aggressively when the date window is wide. At the first rate-limit error during a dispute fetch, Claude is told to stop, write `PayPal: rate-limited — not included` in Sources and carry on with the run. Silent retries are ruled out, and Claude suggests a narrower window in their place.

*An empty connector is not treated as a broken one.* From HubSpot the skill fetches open and recently closed tickets plus any feedback submissions. Finding none is a legitimate state for a new or small portal, and it is recorded as `HubSpot tickets: 0`. Only a failure of authentication itself justifies flagging a connector problem.

*Ratings from different sites stay separate.* Claude is told never to total a rating average across review sites. Google's average and Yelp's average describe different populations, so an owner who quoted a blended number to a customer would be wrong.

*Each run closes with a Sources block.* This block lists counts, identifies on every line the connector that was actually read, and states failures or caveats. The skill's stated reason is: "A source that is missing looks exactly like a source with nothing bad in it unless it is named."

The first two rules feed the fourth. A rate-limited PayPal pull and an empty HubSpot portal both produce no records, but the Sources block shows one as not included and the other as a count of zero.